**We keep adding workspaces. Is there a way to make one federation rule cover all of them, including ones that don't exist yet?**

Set `applies_to_all_workspaces` to `true` with the Claude API's beta Update Federation Rule endpoint (`POST /v1/organizations/federation_rules/{federation_rule_id}`). The rule is then enabled for every workspace in the organization, including workspaces created later.

```json
{"applies_to_all_workspaces": true}
```

Turning it off has a condition: setting it to `false` is rejected with a 400 error if no workspace would remain enabled. A rule that has only a legacy `workspace_id` binding continues to mint tokens. For rules enabled through `applies_to_all_workspaces`, the target service account must be a member of the workspace that the token is scoped to.